**Q: I added Claude-generated context to my chunks and retrieval got worse. I thought more context could only help. What went wrong?**

Check for truncation first. Contextual Embeddings prepend a Claude-written description to each chunk before embedding, which makes the input to the embedding model longer than the chunk alone. The Claude Cookbook contextual retrieval guide (September 13, 2024) warns that some embedding models have fixed input token limits. When performance drops after contextualizing, the combined text may be exceeding that limit and getting cut off.

Truncation is a possible cause and not a certain one, so compare the length of your contextualized chunks with your embedding model's input limit. If they are being truncated, the guide's suggestion is to consider an embedding model with a larger context window.